**Q: My approval dialog just says "allow this tool?", which tells people nothing. Does the TypeScript Agent SDK give me the reason, the file involved, or whether a sub-agent is asking?**

It can provide all three. The `canUseTool` permission callback in the Claude Agent SDK for TypeScript receives these optional strings in its `options` argument:

- `decisionReason` explains why the permission request was triggered.
- `blockedPath` is the file path that triggered the request, if applicable.
- `agentID` is the sub-agent's ID when the call runs within a sub-agent.

```typescript
const canUseTool: CanUseTool = async (toolName, input, options) => {
  const { decisionReason, blockedPath, agentID } = options;
  console.log(toolName, decisionReason, blockedPath, agentID);
  return { behavior: "deny", message: "Needs review" };
};
```

Since each is optional, your dialog should handle any of them being absent.